More of the cache is invalidated when a thinking block gets cleared or dropped from a tool loop in which Claude reasoned after its results. The cause is placement: such a conversation holds additional thinking blocks among the tool results. Those blocks come from interleaved thinking, which is part of adaptive thinking and is on by default in the Messages API. A developer who trims an agent's history should expect this caching effect before removing any reasoning.